An analyst built a small tool that has Claude categorize expense lines. It works in her team's workspace. When she aims it at a second workspace that she can also access, the Claude API returns 403 `permission_error` with this message:

```
The account linked to this API key does not have permission for this endpoint.
```

Her personal Developer API key, scoped to the organization, acts as her and carries her roles. The `anthropic-workspace-id` header now names a workspace where her role doesn't permit the request. She holds Workspace Billing there, and neither Workspace Billing nor Workspace User can send Messages requests.

The cause is the role of the key's owner, which sets this error apart from the 404 `not_found_error` returned for a workspace outside the key's reach. An organization admin can change her role, or she can name a workspace where her role allows API use.